**Q: Total beginner here. What do I need to install and set up in a Python notebook before I can send Claude a PDF to summarize?**

You need the Anthropic Python SDK, a client object and a model name. The Claude Cookbook notebook on PDF summarization through the Claude API, published August 15, 2023, installs the SDK in a notebook cell:

```python
%pip install anthropic
```

It then imports the `Anthropic` class, creates one client to use throughout the notebook, and stores the model ID in a constant:

```python
from anthropic import Anthropic

client = Anthropic()
MODEL_NAME = "claude-sonnet-5-5"
```

The `client` is the object that sends requests to the Claude API, and `MODEL_NAME` is passed as the `model` argument when the PDF request is made.